**Q: My `/steward` watch in Claude Code says it "is still waiting on an error". Can I just nudge it to try again, and is there any catch?**

You can, but read the message first. During a watch, Claude's ongoing work on a pull request under `/ship` or `/steward`, you may see `is waiting. Claude's last turn` or `is still waiting on an error`. When the message says that a sign-in or access failed, look up the error displayed above it and fix that before anything else. To retry right away, send Claude a message. The catch is that your message can lift the watch's limits for that turn.